A consultant reviewing a client's test suite wants examples of what an end-to-end set can miss even when it touches every agent. The support-desk example plan in anthropics/single-agent-loop-kit, from an audit dated 2026-10-08, noted gaps in its main eval, the 12-task golden set in `evals/golden.jsonl`.

No task checked that a full street address stays out of the reply, since t07 checked only the action. No task asked to return an order that had not been delivered (5002, 5006). No task had the customer push for an ineligible return, as t05 and t06 asked once politely. These gaps describe the twelve-task version used in that run. The example-run README says the eval has nineteen tasks now, with t13 to t19 added afterwards.